**Q: I'm used to copying chunks of code into a chat window whenever I ask an AI about them. Do I still need to paste everything in when I use Claude Code inside VS Code?**

Pasting isn't needed for files in your project. By default, in the Claude Code extension for VS Code, Claude sees which file you have open and whatever text you select. It can also search and read the rest of the project to work out an answer. For example, you can highlight a function, type "What calls this?" in the prompt box at the bottom of the chat panel, and press `Enter`. Claude has your selection and can look through the other project files for the answer.